Shutting down a Claude Enterprise MCP tunnel install without `helm uninstall` still begins by scaling to zero replicas and waiting for the gateway pods to be deleted:

```bash
kubectl -n mcp-tunnel scale deployment/mcp-tunnel --replicas=0
kubectl -n mcp-tunnel wait --for=delete pod --timeout=330s \
  -l app.kubernetes.io/instance=mcp-tunnel,app.kubernetes.io/component=gateway
```

What follows depends on the deployment tool. Removing the resources listed in the install's manifests finishes the job under `kubectl apply`. Disabling automated sync before the scale-down and deleting the install's Application afterward is the Argo CD route.